**Giving roles to groups from a newly connected identity provider**

To have a group from Okta or Microsoft Entra grant a role in Claude, an admin selects + on the role, assigns the group and picks the identity provider it comes from. This is repeated in each child organization. Beforehand, that organization's admin settings need a provisioning mode, either SCIM directory sync or just-in-time (JIT), and the **Enable group mappings** setting turned on, both under **User provisioning**. Only Claude Enterprise organizations have seat-tier mappings, which follow the same procedure. Multiple identity providers is a centralized management beta on Enterprise plans and Claude Platform.